**Two ways to reframe the GLP-1 T cell project**

Phase 2 of the Parameter Fixation Strategy, part of the scientific-problem-selection skill in Anthropic's Bio-Research plugin, is a case study. The proposed project is to engineer a T cell that produces GLP-1 (glucagon-like peptide-1) for continuous supply. In the skill's analysis, the proposal fixes two parameters, meaning two project-defining choices, at the same time: the problem, which is improving the delivery characteristics of GLP-1 receptor agonists, and the solution, which is an engineered T cell. The skill judges the result a poor technique-application match and offers two alternatives, each keeping one choice and releasing the other.

| | Fix GLP-1 delivery | Fix the engineered T cell |
|---|---|---|
| What floats | The solution | The application |
| Better options, per the skill | Peptide engineering for extended half-life, oral peptides, small molecules, B cells | Local-acting peptides (cytokines, chemokines, growth factors) for oncology, autoimmunity or regeneration |
| Why the original pairing is weak | T cells are not designed for protein secretion, and B cells secrete protein better | GLP-1 doesn't leverage a T cell's natural capabilities |
| Best for | A trainee in a metabolism lab who cares about GLP-1 | A trainee in an immunology or cell engineering lab |

The skill does not rank one column above the other. Its key insight is that the parameter to fix depends on the scientist's own interests and on the lab's expertise. Both framings can lead to great projects, but the skill stresses that they are different projects: one searches for a better way to deliver GLP-1, and the other searches for a better job for an engineered T cell.